**Weird one: I logged in with `ant auth login` five minutes ago, and my Ruby app on the Claude API SDK seems to be picking up an old login. I thought the CLI and SDKs always shared one config folder?**

Not in every setup. On Linux and macOS, when `XDG_CONFIG_HOME` is set, the `ant` CLI uses `$XDG_CONFIG_HOME/anthropic`. The Python, Java, Ruby and PHP SDKs read `~/.config/anthropic/` instead. The SDK then either finds no login or finds an older one sitting in its own folder.

Windows has a similar mismatch: the PHP SDK before 1.11.0 reads a different folder from `ant`.

To bring them together, set `ANTHROPIC_CONFIG_DIR` to the `Config dir` value that `ant auth status` prints.